**Q: Surely listing lots of secondary endpoints raises our odds of showing an effect on at least one? Does the clinical-trial-protocol template in anthropics/healthcare encourage that?**

It recommends the opposite. The NIH/FDA clinical protocol template in the clinical-trial-protocol skill advises keeping the list of secondary endpoints short. Its reasoning is that, after appropriate correction for multiplicity (the statistical adjustment for testing several endpoints), the chance of demonstrating an effect on any secondary endpoint becomes increasingly small as the number of endpoints increases. The template also says that primary and secondary endpoints should be adjusted for multiplicity, and that if a claim is sought for the secondary endpoints, the statistical plan for that adjustment should be aligned with those objectives.